**We've got older NCRs written under contract version 3 of the claude-for-manufacturing plugin. What happens when one of them reaches `root-cause-capa`?**

The skill degrades and reads the record cautiously. The NCR (nonconformance report) contract in the claude-for-manufacturing plugin of anthropics/claude-plugins-official is at version 4, and it specifies what `root-cause-capa` does when a version 3 record lacks the version 4 fields.

Three behaviors apply. The skill reads `qty_suspect`, the number of suspect parts, as possibly a minimum. It treats the escape, meaning parts having reached or passed a customer, as not ruled out. It also says that the record predates those fields.